Mei has the address and token for her agency's AI proxy. Her instinct is to write them into a permanent config file at once, but she has been burned before by saving a wrong value and forgetting where it lived.

Claude Code accepts the base URL and credential of an LLM gateway, the proxy between Claude Code and the model provider, in two places. Shell environment variables last for one terminal session. A Claude Code settings file persists across sessions.

For a first connection, the shell comes first:

```bash
export ANTHROPIC_BASE_URL=https://llm-gateway.example.com
export ANTHROPIC_AUTH_TOKEN=sk-gateway-key
```

With her own values exported, Mei runs the verification request, a one-token request sent straight to the gateway that confirms the URL and credential work. Only after it succeeds does she move the values into a settings file such as `~/.claude/settings.json`.